A curl command that links a bakery chain's cloud bucket to its Claude-powered recipe-costing tool works for one engineer. A colleague runs it with her own access token and gets an error on every setup call.

These are the Admin API requests that set up External Storage, the customer-owned storage option of Enterprise Frontier Safeguards (EFS, in beta). They return an error in three cases:

1. The organization doesn't yet have access to EFS.
2. The request leaves out the beta header.
3. The request uses an access token that lacks the `org:admin` scope.

Both engineers belong to the same organization and send the same headers, so the first two causes drop out. The token is what differs. She should check whether it carries `org:admin` and, if it doesn't, switch to a token that has that scope.